Priya sells handmade soap through a Shopify shop and wants her storefront to look new. She asks a friend whether a redesign done with Claude gives her anything specific to Shopify, or only a standalone web page.

Her friend points her to the Website Redesign & Landing Page Design plugin in the Claude marketplace. Its listing says that Claude builds the new version as a finished HTML page, and adds: "For a Shopify shop, you also get a section file." So a Shopify merchant like Priya receives two things, the HTML page and a section file. The listing names the section file only for Shopify shops. To use it, she adds the plugin to Claude and links her shop.